**What has to be true about a tool before I can name it in `tool_choice` when I'm also using programmatic tool calling?**

Its `allowed_callers` field, which lists who may invoke the tool, must include `"direct"`. On the Claude Messages API, naming a tool in `tool_choice` when its `allowed_callers` omits `"direct"` returns an `invalid_request_error`.

Which fix you apply depends on how you want the tool used. If you need `tool_choice` to select it, add `"direct"` to that tool's `allowed_callers`. If you want to keep it without `"direct"`, remove it from `tool_choice` and let Claude call it from the code it writes in the code execution container (tool version `code_execution_20260120` or later), which is what programmatic tool calling does.